**Q: Should I count `thinking_mismatch_allowed` entries in my `drop_block_probe.py` results as broken conversations?**

Read them as a failed measurement instead. `drop_block_probe.py` replays captured conversations against the Claude Messages API to measure preserved-thinking breaks, and it sets `thinking.block_binding.prefix_mismatch_behavior` on every request, under the beta header `thinking-binding-controls-2026-08-01`. The API never returns a `thinking_mismatch_allowed` entry in `input_transformations` for a request that sets that field. Seeing one therefore means the field was stripped somewhere between the probe and the API. The probe marks that turn as not evaluated and the run as inconclusive. Find what removed the field on the way, then run the replay again to get a usable result.